**Moving up from Claude Sonnet 5 to Claude Opus 5.6. I figured the pricier model would accept everything Sonnet 5 does. Wrong?**

Wrong in a few places. Among other changes from Claude Sonnet 5, Claude Opus 5.6 does not let you disable thinking. To get less thinking, reduce the effort level. Forcing a tool call is also unavailable: `tool_choice` has to use the type `auto`, which is the default, or `none`, and you request a tool call through the prompt.

Finally, Claude Opus 5.6 has a lower default effort than Claude Sonnet 5, which matters for any request that relies on the default. Messages API requests that still disable thinking or force a tool can return a 400 error.